When people join or leave a Zoom Video SDK for Web session, a chat interface should update its list of message receivers. The partner-built Zoom plugin in the anthropics/knowledge-work-plugins repository makes this one of its chat key points, "Update receivers list". Its React example listens for two events, `user-added` and `user-removed`, and responds to either one by storing a fresh result from `chatClient.getReceivers()`:

```typescript
setReceivers(chatClient.getReceivers());
```